Before letting her team install a Claude Code plugin published as an npm package, a platform engineer named Ines has been opening the package and reading its install scripts, worried about what would execute on each laptop during installation.

Claude Code 2.1.275, released on September 17, 2026, changed how plugins from an npm source are fetched. They are retrieved with this command and then integrity-verified:

```
npm pack --ignore-scripts
```

The result is that a package's install scripts no longer run when Claude Code installs the plugin. The change was specific to plugins installed from an npm source. It matters to plugin authors as well: a plugin whose package counted on an install script to do setup work will not have that script executed. Ines can check each laptop's version with `claude --version`.